If a newly created workspace uses a customer-managed encryption key, the creation record in the Claude Compliance API feed gives that key's tagged ID in `external_key_id`; the field is absent for a workspace without one. The same record can hold the workspace's `name` and its `display_color`, a hex code such as "#ACA1CC", alongside `workspace_id`. `GET /v1/compliance/activities` returns this record with the type `platform_workspace_created`.